A bad migration forces a fleet-maintenance reporting app to restore its database from the previous night's backup. When the renewal job runs, garages lose their Claude access one after another, including those whose current credentials are still held in memory.

The backup contained old refresh tokens. Under Claude Platform OAuth (beta), each refresh token works once, and a refresh returns a replacement. If a replaced refresh token is sent again more than 30 seconds later, every token of that `billing:attribution` connection (the link that bills the customer's Claude organization) is revoked, the current access token included.

Only the most recently returned `refresh_token` should ever reach `https://auth.claude.com/v1/oauth/token`. The app saves each new value as soon as it arrives, and after a restore it treats any refresh token that may have been replaced since the backup as unsafe to send.